**Q: Halfway through a conversation I realized I'd left the wait tool out of my Claude request. What does it cost to add it now?**

Possibly two things. The wait tool, which Claude calls to wait on an async tool call that is still running, is an entry in `tools`. Adding it mid-conversation changes `tools`, and that change invalidates the prompt cache.

The second cost applies to preserved thinking on the Claude Messages API. Preserved thinking runs a prefix check on the earlier part of the conversation, and adding the wait tool entry can fail that check. So can editing the entry afterwards. The outcome of a failed prefix check depends on the model.

For future conversations, declare the wait tool on the first request and leave its entry unchanged.